**Q: I pulled connector usage from mid-June through July 2026 and expected managed-auth numbers for at least the July part. Everything is null. Is it broken?**

That is the defined behavior. In date-range rollup mode (`starting_date`/`ending_date`), the Claude API's Get Connector Usage endpoint reports every managed-auth field as null when the range starts before 2026-07-01, never a partial-window value. Move the start date:

```
GET /v1/organizations/analytics/connectors?starting_date=2026-07-01&ending_date=2026-08-01
```

For a window starting on or after 2026-07-01, `managed_auth_distinct_user_count` and `individual_auth_distinct_user_count` are computed exactly, as distinct users with at least one qualifying day. The null-versus-0 rules and the rules for mint events (managed credentials being provisioned for users) apply to the window in place of the day. A Claude Enterprise plan and a `read:analytics` API key are required.